**I'm fairly new to the Claude API's organization endpoints, and I want to see which workspaces one of our service accounts has. I already have an Admin API key, so I can just use that, right?**

No, an Admin API key won't work here. The operation you want is "List Workspaces For Service Account", and it needs an OAuth access token with the `org:admin` scope. You can obtain one with `ant auth login --scope org:admin`, or through a workload identity federation rule.

With that token, send a GET request to this path, filling in the service account's ID:

```
GET /v1/organizations/service_accounts/{service_account_id}/workspaces
```

The path is identical to the one used for adding a workspace to a service account. The method differs: GET lists, and POST adds.